Captions that highlight each word at the moment it is spoken are the goal of a sample request on a Claude marketplace listing. The request starts from an interview, asks for it to be transcribed, and then asks for those captions to be added. It is the example given for the captioning use of Picsart Media Studio, a plugin that edits video in Claude.